Diego reported a bug in a Claude Code plugin he uses for release notes, and the author replied that the fix was pushed yesterday. Diego runs `claude plugin update` and gets this message, with the bug still present:

```text
<name> is already at the latest version (<version>).
```

Claude Code detects plugin updates by a version that it computes, and the message means that this computed version is unchanged. The plugin's files on disk therefore stay as they were, even though new commits exist. One way this happens is a plugin manifest that pins `"version"`: the computed version stays the same until the author changes that string, so Diego can ask whether the author bumped it.

The command isn't always without effect in this state. An update that the user starts can still retry an unfinished install of the plugin's Node.js dependencies in the cached copy.